**Q: We connected our plant systems during setup, so I assume Claude for Manufacturing's `daily-production-report` skill updates the schedule itself once it finds a good move?**

It does not. The skill's reschedule proposal, its suggested schedule move, is drafted for the scheduler and is never applied to any system. The `reschedule-scope.md` reference file states the limit in two sentences: "This skill writes nothing to a system of record. It reports, prices, and proposes."

If the report suggests running a job on a different cell, your schedule stays as it was. What you receive is a draft describing the move, what it displaces, what still misses and what was checked, for the scheduler to accept or reject.